**Durations that add up to more than the clock shows**

A travel-itinerary service measures latency by adding the duration of every tool call to the duration of every model request. After the team moved its Claude Managed Agents sessions (beta, `managed-agents-2026-04-01`) to async tools, the sums sometimes exceeded the elapsed time, and the trace viewer drew tool bars alongside model bars.

The traces are behaving as designed. In a session with async tools, the OpenTelemetry span of a call that the API runs can overlap model requests. A span records one timed unit of work, so adding overlapping ones counts the same seconds twice. The developer should remove any assumption that call spans and model requests alternate in sequence. For time spent in the `running` status, turn spans are the better unit to read, since each covers one period of `running` and is the parent of the API-run calls within it.